A Claude feature can be steady enough to use regularly and still not be generally available, because Anthropic continues to adjust its behavior using what real usage teaches it. Such a feature has moved beyond the earlier stage of development that Anthropic calls research preview. The label Anthropic gives to a feature at this later stage is "beta."